**Q: Are there hard numbers on Claude saving primary care doctors time? Someone mentioned Elation Health cutting chart review by more than half.**

That recollection is accurate. Anthropic's case study summary reports that Elation Health reduced chart review time by 61% with Claude. Anthropic says the reduction helps primary care clinicians spend less time on documentation and more time on patients. On Anthropic's healthcare solutions page, Elation Health CEO and Co-Founder Kyna Fong says the company chose Claude for the strength of its model and its reputation for responsible AI, calling that balance of performance and trust a decisive factor.